**Q: I'm new to the Zoom Video SDK on Linux. My understanding is that session events come through one callback class whose methods are all pure virtual, and that I attach it to the main SDK object. Is that right?**

Yes. The Linux API reference in the partner-built Zoom plugin (in the anthropics/knowledge-work-plugins repository) describes `IZoomVideoSDKDelegate` as the C++ interface of event callbacks for session events. Every method in it returns `void` and is declared pure virtual with `= 0`. You attach a delegate through `IZoomVideoSDK`, the main singleton object, by calling `addListener`, and you detach it with `removeListener`. Both take a pointer to the delegate:

```cpp
// IZoomVideoSDK
virtual void addListener(IZoomVideoSDKDelegate* listener) = 0;
virtual void removeListener(IZoomVideoSDKDelegate* listener) = 0;

// One IZoomVideoSDKDelegate method
virtual void onSessionJoin() = 0;
```